**Two families of requests, one beta value**

Setting up customer-owned storage for Enterprise Frontier Safeguards (EFS, in beta) through the Admin API involves two families of requests. The `ant` CLI and the Anthropic SDKs treat them differently.

The first family acts on an *External Storage*, which is Anthropic's record of your bucket rather than the bucket itself. The second family acts on a *workspace* and sets `inference_data_privacy`. Attaching a bucket to a workspace and detaching it again belong to this second family.

Both families use one beta value, `efs-2026-10-01`. On the wire, for example while setting up a Google Cloud Storage bucket, it appears as `anthropic-beta: efs-2026-10-01`. What differs is who supplies it:

| Request | Anthropic SDKs | `ant` CLI |
|---|---|---|
| External Storage | Added automatically | Added automatically |
| Workspace request that sets `inference_data_privacy` | You pass `efs-2026-10-01` to the SDK | You pass `efs-2026-10-01` with `--beta` |

A script can therefore work through its External Storage calls without mentioning the beta, and then reach an attach call that carries no beta header unless the author added one. The detach call has the same gap, in the SDKs and in the CLI.

The other two headers have no such split. For either family, the CLI and the SDKs send your credential and the `anthropic-version` header, so neither needs to be written by hand. The developer's header work with these clients comes down to the beta value on workspace requests that set `inference_data_privacy`.